**Q: I take payments online through PayPal and in the shop through Square. Will the pulse make me choose one, and what exactly does it add up?**

No choice is needed. The Revenue & Sales section of the business-pulse skill, in Anthropic's Small Business plugin, uses whichever of PayPal, Square and Stripe are connected. When both PayPal and Square are connected, it reports combined figures and per-source figures.

For each of the two, the skill sums completed settlements over a 7-day window and compares that with the prior 7 days to compute a delta for the sales trend. It also checks PayPal for failed or pending transactions and flags any over 200, measured in the business's own currency.